Global instructions in Claude Cowork become part of Instructions for Claude once a user has the new Claude experience. Instructions for Claude is the account-wide setting whose contents are applied to all conversations with Claude. Anyone who used Global instructions in Cowork should open that setting and check that the instructions there are what they want.